`environment_id` has "id" in its name, yet in the Field monitor deployment file for Claude Managed Agents it holds a relative file path. The `agent` key is filled the same way. Neither value is an ID:

```yaml
agent: "./agent.md"
environment_id: "./environment.yaml"
```

The first line selects the agent definition that the `Weekly field digest` deployment runs, and the second refers to the environment through a YAML file called `environment.yaml`.